The head of IT at a logistics company wants every dispatcher's Claude chats to carry context forward. She is hunting for a per-person switch so that she can flip it for the twelve who haven't bothered.

No such switch exists. On Claude Team and Enterprise plans, Owners and Primary Owners turn memory on or off for the whole organization in Organization settings > Capabilities, and that organization-wide setting is on by default. While it is on, individual users manage their own memory settings, and owners can't turn memory on for individual users. Her part is to confirm that memory is on in Organization settings > Capabilities. After that, she can ask the twelve dispatchers to open Settings > Your Claude, where each member checks their own memory setting.